**Offering a declared tool and a brand-new tool in one step**

An application sometimes has to hand Claude two tools at once: one it declared earlier and one it has only just learned about. A single system message handles both. The new tool needs its name, description and input schema spelled out, which requires the beta header `inline-tools-2026-09-15`. The declared tool needs only its name.

```json
{
  "role": "system",
  "content": [
    {
      "type": "tool_addition",
      "tool": {
        "type": "tool_definition",
        "definition": {
          "name": "read_file",
          "description": "Read a file from the project.",
          "input_schema": {
            "type": "object",
            "properties": { "path": { "type": "string" } },
            "required": ["path"]
          }
        }
      }
    },
    {
      "type": "tool_addition",
      "tool": { "type": "tool_reference", "name": "run_tests" }
    }
  ]
}
```

The first form is `tool_definition`; the second is `tool_reference`.